**I'm new to this. Do I have to type the model's name into my Claude Code status line script by hand, or can it figure out which one I'm using?**

There's no need to hardcode it. The JSON session data that Claude Code sends to your status line script on stdin includes `model.display_name`, the name of the current model. The example cost-tracking and multi-line status line scripts both read that field and print it in square brackets at the start of the line. In Bash with `jq`:

```bash
input=$(cat)
MODEL=$(echo "$input" | jq -r '.model.display_name')
echo "[$MODEL]"
```

Python scripts read it as `data['model']['display_name']` after `json.load(sys.stdin)`, and Node.js scripts use `data.model.display_name` after `JSON.parse`.